**Four dates to calendar after service**

Four dates need to go on the calendar at once when a subpoena is served: response, objection, production and the window for a motion to quash. Extending the response date through a meet-and-confer is standard when more time is needed. The objection date depends on the federal or state rule and any local variant, production falls due if the objections fail, and timing is critical for a motion to quash. Step 7 of `subpoena-triage`, a skill in the litigation-legal plugin of Anthropic's claude-for-legal repository, makes calendaring all four an immediate action item for Claude.